Halfway through drafting a novel outline with Claude, Sofia decides the plot went wrong twenty messages ago. She wants to return to that moment and explore a second direction while keeping the first intact, and she spends several minutes searching for the control that would split the thread in two.

She won't find one. Sofia's Pro account has the new Claude experience, in which Claude Cowork and chat are merged, and branching a conversation from an earlier point isn't available there. It is a current limitation of the merged experience. She can still redirect Claude in the conversation by telling it what to change. The new experience runs on web, desktop, and mobile for Pro, Max, and Ultra plans, and on Team and Enterprise plans where Chat and Cowork unified is turned on.